**Same claude.ai email in Claude Code and in the Chrome extension, yet I get "Browser extension is not connected". Surely matching accounts is enough?**

It isn't if you are a member of more than one claude.ai organization. Claude Code and the Claude in Chrome extension must both be signed in to the same organization, and a mismatch makes Claude's browser tools return exactly that error, even with one shared account.

Run `/status` in Claude Code and note the `Organization` row, then compare it with the organization the extension uses. Switching the extension's organization requires logging out of it, which deletes the shortcuts and scheduled tasks saved there, so restart Chrome and Claude Code and reconnect with `/chrome` first.